Tracing how Bell Labs thinking on submarine telephone lines changed over time required reading many historical papers side by side. Claude's Projects feature allowed multiple papers to be uploaded, compared and crosschecked, and Artifacts was used to put an objective analysis of the findings on a website. Both uses come from Evan Dreyer, who credited Claude with enabling almost all of the research for the group he organized, the Tahoe Lead Removal Project.